**Q: `display_name` on `anthropic_skill` is only a label, so I can change it whenever I like with no side effects, yes?**

No. It is a label, but changing it replaces the skill, and replacement deletes every published version. With `deletion_protection` at its default of `true`, Terraform refuses that replacement until you set the argument to `false` and apply that change first.

In the Anthropic Terraform provider's `anthropic_skill` resource, `display_name` is an optional string: a single-line label of at most 255 characters. If you leave it out, it defaults to the `name` in the skill's `SKILL.md`. The provider's example gives a skill named `sql-style` this label:

```terraform
display_name = "House SQL style"
```